**The `--export` mode of the entity-compliance skill**

`--export` is Mode 5 of the entity-compliance skill in the corporate-legal plugin of Anthropic's claude-for-legal repository.

```
/corporate-legal:entity-compliance --export [--format csv|table]
```

It produces a flat export of the compliance tracker, suitable for sharing with finance, legal ops or an outside registered agent. CSV is the default format. Passing `--format table` gives a markdown table meant for pasting into a report or a Slack message, and that table is limited to the next 90 days of filings.